An account manager notices that a buyer's drawing has an empty revision box, and the cover email says a hole pattern is about to change. She wants both points raised with the buyer, but in a message that someone at her company approves.

Step 4 of the `rfq-to-quote` skill in the Claude for Manufacturing plugin drafts the open questions back to the customer as sendable email text. The draft includes a drawing with no revision and any change the customer says is pending, so both of her points are covered.

Sending is left to a person. This is Gate 1, the first of the skill's four approval points, and the estimator is the one who sends the questions. The skill itself sends nothing to the customer from this step. Once the estimator says the email has gone, it records Gate 1 in `gates_passed`.